**How to declare a custom tool with the Anthropic Terraform provider**

The `anthropic_beta_agent` resource manages a Claude Managed Agents agent, and a custom tool is added to it as a `custom` entry in the `tools` list. The entry has four optional attributes.

1. Choose a `name`. It has to be unique, run from 1 to 128 characters, and contain only letters, digits, underscores and hyphens.
2. Write a `description`. The agent is shown this text to help it decide when to use the tool.
3. Supply `input_schema`. The attribute is a String, and the string holds a JSON Schema that defines the input parameters the tool expects.
4. Set a `permission_policy` if the default does not suit. The nested options are `always_allow`, `always_ask` and `auto`, the same three offered for the `write` tool and for `agent_toolset_20260401.default_config`.

```terraform
resource "anthropic_beta_agent" "example_beta_agent" {
  model = { id = "claude-opus-5-5" }
  name  = "My First Agent"
  tools = [{
    custom = {
      name              = "lookup_order"
      description       = "Returns the status of an order."
      input_schema      = "{\"type\":\"object\",\"properties\":{\"order_id\":{\"type\":\"string\"}}}"
      permission_policy = { always_ask = {} }
    }
  }]
}
```

A custom tool with no policy gets `always_allow`. Taking the `permission_policy` line out of the example later would therefore reset `lookup_order` to `always_allow`, with one exception. On Amazon Bedrock the removal keeps the current value, though editing or moving the list entry can reset it.